# Self-check: four questions on the Claude API's tool use system prompt

A Claude API request that uses `tools` automatically receives a special system prompt that enables tool use. The `tool_choice` setting controls whether Claude must call a tool, and it affects the size of that prompt. Try each question before reading its answer.

**1. A request provides one tool and sets `tool_choice` to `none`. Another provides no tools and also uses `none`. Do both avoid the system prompt tokens?**

No. Only the request without `tools` uses 0 additional system prompt tokens. The published per-model counts assume at least one tool, and with a tool present, `none` shares the count for `auto`.

**2. Which settings share a count, and which count is larger?**

`auto` and `none` share one figure, while `any` and `tool` share another. On every model that has both figures listed, the `any`/`tool` figure is higher.

**3. How many tokens apply on Claude Sonnet 5.6 with `tool_choice` of `any`?**

No figure is listed. Claude Opus 5.6 and Claude Sonnet 5.6 show 285 tokens for `auto` or `none`, and Claude Opus 5.5 and Claude Sonnet 5.5 show 286. All four lack an `any`/`tool` count.

**4. Which listed model has the largest tool use system prompt?**

Claude Opus 4.7, with 675 tokens for `auto` or `none` and 804 for `any` or `tool`. Claude Opus 4.8 is far smaller at 290 and 410 tokens, which is 385 and 394 fewer.

None of these numbers includes the tokens in the `tools` parameter or in `tool_use` and `tool_result` blocks. Those are counted separately.